Ten minutes after receiving a fresh token, a logistics chatbot finds that Claude API calls billed to one shipping client have stopped working. The clock can't be the cause, so the on-call developer asks what else could cut access.

With Claude Platform OAuth (beta), several events revoke the tokens of a `billing:attribution` connection, the link that bills a customer's Claude organization. Revocation includes the current access token. The developer can check whether any of these happened:

- The customer unlinked, or the app did.
- The workspace that the tokens run in was archived.
- The app revoked one of the connection's tokens at `https://auth.claude.com/v1/oauth/revoke`.
- The customer approved a new authorization request with different scopes for the same user profile (the record that represents the customer), and the app exchanged its code. The new connection then replaces the earlier one.

Resending a replaced refresh token more than 30 seconds later has the same effect.